**Q: New to this. What IDs do I need to have on hand to disable a federation rule for a workspace, and where do they go?**

You need two, and both go in the URL path. The Claude API's Remove Federation Rule Workspace endpoint (beta) takes these path parameters, each a string:

- `federation_rule_id` is the ID of the workload identity federation rule.
- `workspace_id` is the ID of the workspace to disable the rule for.

The rule ID comes first and the workspace ID comes last:

```
DELETE /v1/organizations/federation_rules/{federation_rule_id}/workspaces/{workspace_id}
```

Besides the two IDs, you need an OAuth access token with the `org:admin` scope, since this endpoint does not accept Admin API keys.